A user types a follow-up while Claude's previous turn on a message thread is still paused. That text should wait: no new `user` message belongs on a paused thread. Message threads are the beta Messages API feature, enabled by the `message-threads-2026-08-12` header, in which the server keeps the conversation briefly. To let the turn go on, continue from the paused response's `id` using `"messages": []`. A 404 at that point is handled by replaying the whole conversation as a new thread, and the replay must contain the paused response. This procedure applies to responses that end in `pause_turn`.